Tracking who owes what between client meetings is handled in the fictional Miller demo by a table of items, each with an owner and a status. One row shows an umbrella liability quote, owned by the advisor and still open; another shows a beneficiary update on a rollover IRA, owned by the Millers and done 7/18. With a real client, the CRM task list provides open items and email provides correspondence. The `/pre-meeting` document in Anthropic's Claude for Financial Advisors plugin titles this "Since We Last Met".